**Two tools named `screenshot` in one request**

Declaring the computer use toolset next to the browser use tool can leave a Claude API request with a `screenshot` member in each, and one of your custom tools may reuse a browser member's name as well. Such overlaps are allowed. What is not allowed is including the browser toolset entry twice, or giving some other entry in `tools` the name `browser`. To route overlapping calls, your application reads the field that tells them apart, `toolset_name`; browser calls show `"toolset_name": "browser"`.